Reviewing a junior colleague's pull request, team lead Sofia wants a short list of leftovers from the older library that should block the merge. The server is meant to be on the current generation.

The SDK v2 guide in Anthropic's mcp-builder skill lists what a server on v2 of the MCP (Model Context Protocol) TypeScript SDK must not use:

- imports from `@modelcontextprotocol/sdk/...`
- raw-shape schemas such as `inputSchema: { q: z.string() }`
- Zod 3 or `zod/v3`
- hand-wired `StreamableHTTPServerTransport` instances
- a shared `McpServer` instance returned from the `createServer()` factory, meaning one created at module scope and reused across HTTP requests

The last item is easy to miss. According to the guide, a shared instance passes manual tests that send one request at a time, but a request arriving while another is being served fails with `-32603` "Internal server error".